**`slack.workspace_id` and `slack.channel_id`: first letters**

`slack.workspace_id` in the Claude Tag API holds Slack's own workspace ID, which begins with `T`, or with `E` for an Enterprise Grid. Slack's API refers to a workspace as a team, so this value is the team ID. `slack.channel_id` holds Slack's own channel ID, beginning with `C` or `G`. An ID starting with `wrkspc_` identifies a Claude Platform workspace and is unrelated to either. The Claude Tag API is in beta and available only to Claude Enterprise organizations.